An open-source maintainer ships many small fixes a week and dreads the idea of tidying a long list of finished jobs by hand just to see what still needs attention. In the Claude Code desktop app as redesigned on April 14, 2026, that cleanup happens without him: when a session's pull request (PR) merges or closes, the session archives itself.

Both outcomes trigger the archiving. A fix that gets merged leaves the list, and so does one whose PR is closed. Anthropic's reason for the behavior is to keep the app's session sidebar focused on what's live. After a day of merging some PRs and closing others, the maintainer finds those sessions already archived.